Claude Opus 5.6 holds the position of current Opus model on Claude Platform. The older Claude Opus 4.7 (model ID `claude-opus-4-7`) is classed as a legacy model. Legacy status does not mean that the model is unavailable: Claude Opus 4.7 can still be used. Anthropic nevertheless recommends that developers who use Claude Opus 4.7 consider migrating to Claude Opus 5.6, and it publishes a migration guide that describes what changes when moving between these two models.